# How to authorize a self-hosted sandbox worker on Claude Models on Google Cloud (Anthropic managed)

A self-hosted sandbox worker polls an environment for work items and runs sessions. On Claude Models on Google Cloud (Anthropic managed), each of its calls needs a Google Cloud IAM permission from `claude.googleapis.com`.

**Step 1: Identify the work routes.** The worker's queue actions all fall under `environments.processWork`:

```
GET  /v1/environments/{environment_id}/work/poll
POST /v1/environments/{environment_id}/work/{work_id}
POST /v1/environments/{environment_id}/work/{work_id}/ack
POST /v1/environments/{environment_id}/work/{work_id}/heartbeat
POST /v1/environments/{environment_id}/work/{work_id}/stop
```

In order, these poll for work, update an item, acknowledge it, send a heartbeat for it and stop it. The permission is distinct from `environments.update`, which authorizes `POST /v1/environments/{environment_id}`.

**Step 2: Account for the session itself.** Queue access alone does not let the worker run a session. Among other permissions, it uses `sessions.get` to read the session and its events, `sessions.update` to send tool results back, and `skills.get` to download the skills that the agent uses.

**Step 3: Pick a predefined role.** Both `roles/claude.user` and `roles/claude.admin` contain everything a worker needs. The read-only `roles/claude.viewer` does not qualify, since it holds neither `environments.processWork` nor `sessions.update`.

**Step 4: Grant the role on the Google Cloud project.** Roles for this service are granted at the project. The User role is the narrower of the two sufficient choices, because Admin adds the permissions checked on the Anthropic organization.